**`blockedMarketplaces` and `strictKnownMarketplaces` in Claude Code**

`blockedMarketplaces` and `strictKnownMarketplaces` are managed-settings keys in Claude Code that apply to plugin marketplaces. Claude Code 2.1.117, released April 22, 2026, began enforcing both keys on four plugin operations: install, update, refresh and autoupdate. Enforcement in that release therefore covered the automatic update path as well as installing a plugin.